**My Claude Managed Agents session paused after hitting its spending cap. Do I have to start a new session to finish the job?**

No. In Claude Managed Agents (beta), a session that was created with a budget accepts two kinds of budget update. You can replace the cap by sending a new `max_list_cost`, which is the budget's limit on list cost, or you can remove the cap altogether by passing `"budget": null`. Either update automatically resumes the work that paused when the session reached its cap, so the same session picks the job back up without a separate restart step. Send a new `max_list_cost` when you still want a ceiling, and make it strictly greater than the list cost the session has already consumed.